**Can I make Claude Code refuse to run unless it has just pulled our latest policy?**

Yes, this is called fail-closed startup. Add this key to your managed settings:

```json
{
  "forceRemoteSettingsRefresh": true
}
```

In a session that fetches server-managed settings (available on Team and Enterprise plans), the CLI then blocks at startup until it has freshly fetched them, and it exits if the fetch fails. A session that doesn't fetch server-managed settings starts without waiting.

Check your network policies before turning it on. They must allow `api.anthropic.com`, because when that endpoint is unreachable the CLI exits and users cannot start Claude Code. The `claude auth` subcommands are exempt from the check.